**Asking for reasoning first and parseable SQL second**

A program that runs generated SQL needs the query on its own, while complex questions benefit from Claude reasoning through the steps beforehand. Both needs are met by ending the prompt with two directions, one for an explanation and one for the query, each naming its own XML tag. In the Claude Cookbook's "Text to SQL with Claude" guide, published September 23, 2024, the chain-of-thought prompt closes this way: "Within <thought_process> tags, explain your thought process for creating the SQL query. Then, within <sql> tags, provide your output SQL query." The reasoning block is `<thought_process>`, and the query block is `<sql>`.